Every Friday, a nonprofit's operations director checks by hand whether Claude's Slack spending is nearing the monthly cap. Claude Tag already gives warnings. It posts a heads-up in Slack when the organization's usage passes 75% of the monthly spend limit, and another at 90%. A channel with its own per-channel limit gets the same two heads-ups for that limit.

The warnings won't flood her channels. Each threshold posts at most once per month for the organization's limit, and at most once per month for each channel's limit. The exception comes after a raise: if the limit is increased mid-month, the heads-ups can post again on the way to the new limit. Usage in a one-to-one DM with Claude doesn't post a heads-up.